Five steps carry a design from what a system must do to the trade-offs behind each choice. Requirements Gathering comes first, followed by High-Level Design and then a Deep Dive. Scale and Reliability is fourth, and Trade-off Analysis is fifth and last. This numbered sequence is the framework of `system-design`, a skill in the Engineering plugin that Anthropic keeps in its anthropics/knowledge-work-plugins repository on GitHub.